**Having Claude read a .docx or .xlsx file as text**

To get a summary of a .docx or .xlsx file through the Claude Messages API, first extract its content as plain text. Then insert that text into the user message together with the request, inside an ordinary `text` content block. The conversion is needed because these formats aren't among those the `document` block supports. In Python, with the converted text saved as `document.txt`:

```python
import anthropic

client = anthropic.Anthropic()

with open("document.txt") as f:
    text_content = f.read()

prompt = f"Here's the document content:\n\n{text_content}\n\nPlease summarize this document."

response = client.messages.create(
    model="claude-opus-5-6",
    max_tokens=1024,
    messages=[{"role": "user", "content": [{"type": "text", "text": prompt}]}],
)

for block in response.content:
    if block.type == "text":
        print(block.text)
```